The Finance & Accounting plugin in Anthropic's knowledge-work-plugins repository bundles six skills alongside its slash commands. Their names are `journal-entry-prep`, `reconciliation`, `financial-statements`, `variance-analysis`, `close-management` and `audit-support`. Each covers practices, methodology or formats for one area of accounting work. Two of them, `reconciliation` and `variance-analysis`, share a name with a slash command in the same plugin.